**Q: I came across something called Subtotal: For Brands while browsing Claude plugins. What is it?**

Subtotal: For Brands is a plugin listed in the Claude marketplace, and it does two jobs. The first is answering questions about the verified retail purchases that a brand's customers share with that brand. The second is managing which retailers appear in Subtotal Link. The purchase data comes from Subtotal, which connects brands to purchase history that consumers choose to share from their retailer accounts. A brand team can therefore use the plugin both to study what its customers bought and to adjust the set of retailers shown in Subtotal Link.